**Logging edits to local Claude Code settings files**

To keep a record whenever someone edits `managed-settings.json` or another local Claude Code settings file, set up a `ConfigChange` hook. Expect no hook run for a changed registry policy or MDM (device management) profile, nor for the arrival or refresh of server-managed settings, which Claude Code fetches remotely. Preventing a `policy_settings` change is outside what such a hook can do.